**Does a Messages API feature carry over to Claude agents on Google Cloud?**

A team moving from direct message calls to Claude Managed Agents may wonder which familiar features come along. Some do, and the place to confirm a specific one is the **Availability** part of that feature's page. Two named cases are the beta MCP connector and the Files API, which serve Claude Managed Agents as well as the Messages API. This holds on Claude Models on Google Cloud (Anthropic managed), in which Google Cloud takes care of access and billing and Anthropic runs the Claude API.